A DevOps engineer described her company's repos and internal domains in her project's `.claude/settings.json` so that Claude Code would stop flagging them. Nothing changed.

The location is the problem. The classifier model that checks actions in Claude Code's auto mode ignores `autoMode` in project settings, so the block has to live in `~/.claude/settings.json`:

```json
{
  "autoMode": {
    "environment": [
      "$defaults",
      "Source control: github.com/example-org and every repo under it",
      "Trusted internal domains: *.internal.example.com"
    ],
    "allow": [
      "$defaults",
      "Deploying to the staging namespace is fine, it's isolated from production and resets nightly"
    ]
  }
}
```

The `environment` list describes trusted infrastructure, and the `allow` list names actions that are routine, both in plain English. While moving the block, she should confirm that `"$defaults"` is in every list she sets. Without it, her entries can replace that list's built-in rules instead of adding to them.